A special education co-teacher has students who stall when asked to write a scientific explanation, and she wants fill-in starters with blanks large enough for a pencil. The `k12-lesson-differentiation` skill, published in Anthropic's repository anthropics/k12-teacher-skills, provides for this in science lessons. In its `differentiation.json` file, the field `shared.sentence_frames` holds CER frames, meaning sentence starters for a claim, evidence and reasoning. The frames are written as plain text, with blanks sized for handwriting, and they are placed with the task's writing space. One support in the skill's worksheet template reads: "I claim ____. My evidence is ____. This supports my claim because ____." The skill treats "CER" as a teacher term, so nothing on the printed student page is labeled with it.